The "Powered by Claude" pattern lets an established agent name and a credit to Claude appear together. Its full form in the Claude Managed Agents (beta) branding guidelines is "{YourAgentName} Powered by Claude", and it is allowed when the partner has an existing agent name. The placeholder in braces is swapped for that name, so an agent called Quillby would be shown as "Quillby Powered by Claude". The credit is a choice, because Claude branding is optional for partners.